**Which Access Transparency log responses a client may keep in its cache**

Only two kinds of response from the Access Transparency transparency log never change: full Merkle hash tiles and full entry bundles of leaf bytes. A verifier reading this beta log through Anthropic's Compliance API can keep those in its own cache, and they arrive marked `Cache-Control: private, max-age=604800, immutable`. A partial tile gets different treatment, as do errors, verifier keys, proofs, signed checkpoints and anything else the log returns. Those responses are not to be stored, and their header reads `Cache-Control: private, no-store`.